Tools and schemas go into a Claude API Message Batch as hashes when the batch is built in Ruby. A developer who has modeled a recipe format as a class might try to pass that class in a request's `params`, but the Claude Ruby SDK doesn't accept `BaseTool` or `BaseModel` classes there. The class is still useful as the place where the schema is defined, since one method call extracts the schema from it. That method is `.to_json_schema`, shown here on an application's own `Recipe` class:

```ruby
recipe_schema = Recipe.to_json_schema
```